**Seeing what Claude has noted about you**

A user who wants to check, correct, or remove what Claude remembers in Claude Desktop on third-party (3P) can see every note with its summary and last-update time, with project notes grouped by project name. The path is **Settings > Your Claude**, then **Open** next to **Claude's memory**. The page requires sessions that run on the device and a configuration with the Claude tab turned on, and on releases older than 20.3155.0 the device has to support Claude's virtual machine too.